Carlos wants to compare the matching settings of two federated access rules for Claude, one for staging and one for production. He has been relying on screenshots that teammates pasted into chat.

He can read the settings directly from List Federation Rules, the Claude API endpoint `GET /v1/organizations/federation_rules`. In its example response, each rule has a `match` object with four members, shown here with placeholder values:

```json
{
  "match": {
    "audience": "audience",
    "claims": {
      "foo": "string"
    },
    "condition": "condition",
    "subject_prefix": "subject_prefix"
  }
}
```

`claims` is a map with string values, while `audience`, `condition` and `subject_prefix` appear as single strings. Carlos lists the rules, pulls `match` from each of the two, and diffs those four members. He authenticates with an OAuth access token scoped to `org:admin`, because Admin API keys are not accepted.